Most steps in the IT runbook at a furniture-design cooperative are one-line scripts, including the step that takes ordinary leavers out of its Claude Enterprise organization on claude.ai. The systems developer now has to write the entry for a departing office manager who is one of the organization's admins.

That entry has to be a manual one. Claude Enterprise organizations can call the members and invites endpoints of the Admin API, Anthropic's programmatic interface for organization management, using an Enterprise Admin API key created in claude.ai. Removing an organization admin is outside what the API allows for Enterprise.

The runbook step should read: open the claude.ai organization settings page at https://claude.ai/admin-settings and remove the admin there. Claude Console organizations differ, because the Admin API can remove their admins with the right credential, apart from a few organizations where the request returns a 400 error regardless.